**Q: The newest Claude models must all support the 300k output beta, since older ones do. Safe assumption?**

It isn't. The `output-300k-2026-03-24` beta header raises output to as much as 300k tokens on the Message Batches API for these models:

- Claude Opus 5.5, Opus 5, Opus 4.8, Opus 4.7 and Opus 4.6
- Claude Sonnet 5.5, Sonnet 5 and Sonnet 4.6
- Claude Haiku 5.5

Claude Mythos 5.2, Claude Fable 5.2, Claude Opus 5.6 and Claude Sonnet 5.6 are absent from that list, so don't plan on 300k output from them. Their stated maximum is 128K tokens, the synchronous Messages API limit. Even for a listed model, the header is a beta and concerns batch requests.